Omar inherited a scheduling agent whose old code caps the tokens spent on reasoning. A teammate added a newer setting beside it, and Omar isn't sure which one wins or which to keep.

In the Python Agent SDK's `ClaudeAgentOptions`, `max_thinking_tokens` sets the maximum tokens for thinking blocks, but it is deprecated. Its replacement is `thinking`, which takes a `ThinkingConfig` value and controls extended thinking behavior. When both are present, `thinking` takes precedence. A third option, `effort`, takes an `EffortLevel` and sets the effort level for thinking depth. All three default to `None`.

```python
options = ClaudeAgentOptions(
    thinking=thinking_config,  # a ThinkingConfig value
    effort=effort_level,       # an EffortLevel value
)
```

Omar deletes the `max_thinking_tokens` line and keeps `thinking`.